**A navigation reply carries more than a sentence**

After loading a page for Claude's browser use tool, a working application returns text plus the tab information:

```json
[
  { "type": "text", "text": "Navigated to https://example.com/docs" },
  {
    "type": "browser_state",
    "tabs": [
      {
        "tab_id": "tab-1",
        "title": "Documentation",
        "url": "https://example.com/docs",
        "active": true
      }
    ]
  }
]
```

That is the answer to `navigate`, whose input is `url`, and tab-management results include a `browser_state` block too. Entering the `text` of a `type` call is acknowledged in text. A viewport capture goes back as a content list with a base64 `image/png` image block, which is the answer to `screenshot`.